Storage growth of 240 GiB a day is what one hourly scheduled deployment produces on a self-hosted Claude Managed Agents server on Kubernetes at the 10 GiB size. Every run starts its own session, finished runs' sessions are not archived by the server, and each of them holds on to its volume. The growth continues until those volumes are freed. To use a size other than 10 GiB, change `sandbox.workspace.size`.